# Worked example: running Claude Code with `CLAUDE_CONFIG_DIR` set

Priya sets the `CLAUDE_CONFIG_DIR` variable to give Claude Code a separate configuration directory. On the next start she is warned that `~/.claude/CLAUDE.md and ~/.claude/rules no longer load here because CLAUDE_CONFIG_DIR is set`. A shorter variant reads `~/.claude/CLAUDE.md no longer loads`.

She wants to keep both. For the instructions, she adds one line to the `CLAUDE.md` file in the new directory:

```text
@~/.claude/CLAUDE.md
```

For the rules, she creates that directory's `rules` folder as a symlink to the original:

```bash
ln -s ~/.claude/rules "$CLAUDE_CONFIG_DIR/rules"
```

A second warning says that one of her files `can’t be read properly until it’s saved as UTF-8`. She opens the file in her editor and saves it as UTF-8, which is the whole fix.

Wanting a debug log, she starts Claude Code with `--debug-file` and gets `Debug log not written to <path>`. The message includes its own fix, and in her case that is to restart with a different `--debug-file` path.

Finally, she notices `Transcript saving is off — CLAUDE_CODE_SKIP_PROMPT_HISTORY is set`. Her environment has that variable set, and Claude Code doesn't save transcripts while it is. Saving is also turned off when a session inherits a `CLAUDE_CODE_CHILD_SESSION` marker, in which case the warning reads `Transcript saving is off — inherited CLAUDE_CODE_CHILD_SESSION marker`.